For a Claude Managed Agents session to act on an instruction like "Review the auth module", Java code first opens the session's event stream, since anything that happens earlier is not delivered on it. Then the text is built into a user message event, the event is added to the send params, and both go out with the session ID through the beta method `client.beta().sessions().events().send(...)`.

```java
try (var stream = client.beta().sessions().events().streamStreaming(session.id())) {
    var message = BetaManagedAgentsUserMessageEventParams.builder()
        .addTextContent("Review the auth module")
        .build();
    client.beta().sessions().events().send(session.id(),
        EventSendParams.builder().addEvent(message).build());
    // read events from stream here
}
```